An app built on the TypeScript Agent SDK can show which tool is running and for how long, because periodic updates arrive while the tool executes. Each update has `type: "tool_progress"` and includes `tool_name`, `elapsed_time_seconds`, `tool_use_id`, a nullable `parent_tool_use_id`, `uuid` and `session_id`. Some updates also carry `task_id`, `heartbeat`, `subagent_type` or `subagent_retry`, so code should treat those four as possibly absent. The type for these updates is `SDKToolProgressMessage`.

```typescript
import { query } from "@anthropic-ai/claude-agent-sdk";

for await (const message of query({ prompt: "Run the test suite" })) {
  if (message.type === "tool_progress") {
    console.log(`${message.tool_name}: ${message.elapsed_time_seconds}s`);
  }
}
```